OpenAPI's `nullable` isn't part of JSON Schema and returns a 400 error in Claude structured outputs. A type list with `null` takes its place. A schema that has `enum`, `const`, or `allOf` needs another form: it becomes one branch of an `anyOf`, with `{"type": "null"}` as the other. On Claude 5.5 and earlier models, properties that allow `null` count toward the limit on union types.

```json
{
  "type": "object",
  "properties": {
    "nickname": { "type": ["string", "null"] },
    "flag": { "anyOf": [{ "const": "urgent" }, { "type": "null" }] }
  },
  "required": ["nickname", "flag"],
  "additionalProperties": false
}
```